**Reviewing our hill-climbing setup: which control actually limits what the loop can execute?**

The session allowlist entry does, meaning the permission you grant so that the eval runner command can run without a prompt. In the `/claude-api hillclimb` loop that entry is the security boundary. The scaffold's harness-integrity gate, which hashes the runner, its lockfiles and `_state.json.harness_paths` and exits 2 on a mismatch, is a change detector layered on top and should not be counted as a second boundary. An agent that can already write anywhere you can is beyond the gate's power to stop. Containment comes from the scope of the allowlist, so limit the entry to the single runner command that you were shown before the first unattended round.